**Checking SQL generated from natural language**

Syntax, data correctness, and row count are among the things that evals, or evaluation tests, check in one Capabilities guide of the anthropics/claude-cookbooks repository. Those evals serve to measure and improve the accuracy of SQL queries produced from natural language. The complex queries themselves are generated through prompting techniques, self-improvement, and retrieval-augmented generation (RAG). The guide that covers both halves is "Text-to-SQL with Claude".